**Q: There's no `managed-settings.json` on this machine, so Claude Code has no admin policy yet, right? I did notice a folder called `managed-settings.d` next to where the file would be.**

That conclusion may be wrong. Files in a `managed-settings.d` folder, in the same directory where `managed-settings.json` goes, also count as Claude Code managed settings. On Linux, for example, that means files under `/etc/claude-code/managed-settings.d`. If that folder holds settings, the machine already has managed settings. This matters when you add a key for Claude Desktop on third-party (3P): on a machine with existing settings you add the key to them and leave `parentSettingsBehavior` as it is, instead of treating them as the machine's first settings.